The error text and the source code are all that a patch writer gets during Step 4 of the Claude Code Migration Kit. The compiler is off limits to it. Build errors have already been divided by module into slices, and Claude is told to fan out these patch writers across the slices. Anthropic's kit calls them fixers, and the no-compiler rule is written into its survey build prompt, `prompts/05-survey-build.md`.